**Virtual Machine Platform: a Cowork requirement in Claude Desktop for Windows**

Virtual Machine Platform is the Windows feature that Claude Desktop for Windows needs in order to use Cowork. Most endpoint management solutions can automate its installation, and it can also be enabled manually:

```powershell
Enable-WindowsOptionalFeature -Online -FeatureName VirtualMachinePlatform -All -NoRestart
```

The feature takes effect only after the machine restarts. The `-NoRestart` flag suppresses the automatic restart for silent deployment, so the administrator must schedule a restart through the management tool.